**Q: My router isn't really a subagent, so I assume the single-agent-loop-kit audit skips it and only lists the specialists. Is that how it works?**

No, the router is inventoried too. In the audit step of Anthropic's single-agent-loop-kit, whatever sits in front of the subagents (a router, orchestrator, intent classifier or planner) gets its own row with the verdict `main`, because it is the piece that becomes the single agent loop. The kit notes that this prompt is usually the longest in the system and holds the rules every team added.

The audit also takes note of the "glue": the code that decides which agent runs, passes context between agents and stitches their answers together. According to the kit, most of that glue goes away as subagents fold into the main agent.